Terraform has just created the agent and sandbox for a pottery studio's class-booking bot, and now the app code needs to know what to call them. The developer is about to open the state file and dig out the identifiers by hand.

Outputs are the simpler route. A Claude Managed Agents session needs the IDs of an agent and of an environment, the cloud container where the agent's tools run. The quickstart for the Anthropic Terraform provider (beta) exposes both:

```hcl
output "agent_id" {
  value = anthropic_beta_agent.assistant.id
}

output "environment_id" {
  value = anthropic_beta_environment.sandbox.id
}
```

The references assume an `anthropic_beta_agent` labeled `assistant` and an `anthropic_beta_environment` labeled `sandbox`, so she should match them to her own block labels. She adds the blocks to `main.tf` and runs `terraform apply`.